**Q: Do I have to open a Claude API account just to manage user profiles when all our traffic is on Claude Models on Google Cloud (Anthropic managed)?**

You don't. On the Anthropic managed offering, user profiles are created in your own organization on that platform. The Google managed offering is the one that keeps them in an organization elsewhere.

Authenticate with Google Cloud credentials, not an API key. There are two ways to make the calls: the latest version of the SDK client for Claude Models on Google Cloud (Anthropic managed), or the organization-level base URL.

When this organization creates the profiles, there is nothing to link first. Each request then carries the ID in the `anthropic-user-profile-id` header, which attributes it to the end customer.